`age -d` decrypts a self-hosted Claude Managed Agents backup when you test-load it, on Kubernetes and on Docker Compose alike:

```bash
age -d -i cma-backup.agekey cma_server-<old-version>.dump.age
```

Both platforms pipe this output into `pg_restore`, which runs with `--no-owner --exit-on-error`. The names `cma-backup.agekey` and `cma_server-<old-version>.dump.age` are placeholders, so substitute the path of your backup key and the path of your backup. The `age` encryption tool must be version 1.4.0 or later.